Retired teacher Anselm reset his laptop, and now Claude's prompt to confirm his identity before signing in to his genealogy site finds nothing to confirm with.

He has lost the passkey that locks his "Ask every time" logins in Claude's saved logins, a beta feature rolling out gradually on Pro, Max, and Ultra plans in the US. First he should check his other devices, or select "Use your phone" and scan the code. If the passkey is really gone, he can select "Start over" on the sign-in card or in his saved logins. That deletes the logins locked with that passkey and can't be undone, so he must enter those passwords again. His accounts on the sites aren't affected, and Claude may stay signed in to sites where it's already signed in. Had he lost the device too, he would log it out under Settings > Account.